How many times a failure pattern has occurred, in which incidents, and whether it is unverified: these details close each correlation row of the fictional runner-infra example in anthropics/oncall-kit, for instance `(seen 1×: INC-113)`. Anthropic's kit calls this provenance and expects it on every row. The correlation table is the third of five parts, preceded by Symptoms and First checks and followed by Known causes and Escalation. Together these five parts form the structure of an oncall-kit triage reference.